A lecturer building a teaching notebook wants students to see at a glance which cells are early in a developmental process and which are late. He would like one color scale laid over the cell map. The veloVI reference in the scvi-tools skill of Anthropic's bio-research plugin (knowledge-work-plugins repository) offers latent time for this. It defines latent time as pseudotime derived from velocity, where RNA velocity is the estimate of a cell's future state from unspliced and spliced RNA.

The value comes from the trained veloVI model `vae` and is plotted with scanpy, imported as `sc`:

```python
latent_time = vae.get_latent_time(n_samples=25)
adata.obs["veloVI_latent_time"] = latent_time

sc.pl.umap(adata, color="veloVI_latent_time", cmap="viridis")
```

The plotting call colors the UMAP by the `veloVI_latent_time` column and uses the `viridis` color map.